**I built several custom skills on my personal Claude account. If I pick the option to bring my stuff over when our company claims the domain for Claude Enterprise, they come too, I assume?**

They won't. That option carries your existing conversations and projects into a new account in the Claude Enterprise organization, but custom skills are not included in a personal-account migration. They stay behind whether you bring your history over or start fresh. Export every skill you want to keep before you migrate, since the original personal account is deactivated in all cases. Don't confuse this with a whole organization migrating from Team to Enterprise, where members' skills are retained and reappear after an admin re-enables them.